**Is there a way to work with mind maps from inside Claude?**

Yes. The Claude marketplace lists MindMeister as a plugin, and its one-line summary is "Build, search, and edit mind maps in Claude." Those three verbs cover the main uses: creating a new mind map, finding maps that already exist, and changing a map's contents, all from a Claude conversation. A mind map is a visual diagram for laying out ideas and information, and MindMeister is the tool in which those maps are made and stored. The marketplace page for the MindMeister plugin has an "Add to Claude" link for adding it.